# Worked example: a counsel whose renewals sneak up

This illustration follows the instructions that the `cold-start-interview` skill gives Claude in the commercial-legal plugin of Anthropic's claude-for-legal repository. The skill interviews a contracts team, then writes a practice profile holding its playbook.

Suppose an in-house counsel says during the interview that renewals catch her off guard, and answers a liability question with just "12 months." The skill wants a warm, curious tone, like a new hire who did their homework, so the opener is "tell me how your team works" and not "configure your settings", and "what's the deal with" replaces "please provide". One follow-up is allowed: "12 months — is that a cap on direct damages only, or total liability?" Claude is told not to drill beyond that.

She named no concrete first task, so she is offered the capabilities list. It includes `/commercial-legal:renewal-tracker`, for deadlines such as what renews in the next 90 days so that no cancel-by window is missed, and `/commercial-legal:amendment-history`, for seeing how a clause such as indemnity evolved over three amendments. The suggested first task is triaging an inbound non-disclosure agreement (NDA), "a 2-minute feel-out of how the playbook reads"; alternatively she can describe what is on her plate and Claude picks.

The close has five steps. Claude shows her a summary of the profile, not the whole file, and asks what it got wrong. It prompts her to connect a research tool. It proposes starter skills tied to her pain point, here offering to scan her contract lifecycle management (CLM) system for everything expiring in the next 90 days. It offers a test run on a contract. Finally, it notes that anything she answered can be changed.